**Walk me through the clicks for enabling risk detection in self-hosted Claude Managed Agents. Also, can I skip a couple of test agents, and does it cost anything right away?**

With the `admin` role, in the console on your server:

1. Select **Risk detection** and click **Turn on risk detection**.
2. Uncheck any agents that you want to leave out, such as your test agents.
3. Click **Turn on for all agents**.

Costs do begin at step 3. The first check starts immediately, it sends the content of recent sessions to your inference provider, and the calls are billed to you. Your release must include risk detection, and the server's inference credential must be able to call Claude Haiku 5.5 (`claude-haiku-5-5`).